**Q: Can I switch off a skill from Legal Builder Hub without deleting it?**

You can, using the `disable` skill in the Legal Builder Hub plugin on the Claude marketplace. It disables a community skill that was installed through the hub and leaves that skill's files in place. The listing names situations it is meant for, including when you want to temporarily quiet a community skill and when you want to stop the skill's hooks from firing. The trigger phrase is "disable [skill]", with the name of the skill you want to quiet in place of the brackets.